A server key that sees a whole workspace is a risk when the browser supplies the session id used as an API path parameter, since a guessed id could read other data. Anthropic's assistant-ui quickstart for Claude Managed Agents guards against this. A download proceeds only if the file id is in that session's own file set, and uploads go to `/api/sessions/[id]/files`. All routes under `/api/sessions/[id]` reject ids that fail to parse or resolve, belong to another agent, lack the metadata tag, or are archived. That gate is `ownedSession()` in `lib/owned-session.ts`.